**What to record when testing a support ticket sorter**

An internet provider's help desk routes incoming tickets with Claude. The developer has been trying different settings on whichever ticket happened to arrive next, jotting notes such as "felt quicker." The notes can't be compared, because every trial used a different ticket and no numbers were kept.

Anthropic's thinking example "Comparing effort levels" offers a cleaner method for Claude Platform. It holds the input fixed by sending one prompt at every effort level, and it compares the runs on two measures: tokens and time. For the help desk, that means choosing one representative ticket, sending that same prompt once at each effort level, and writing down how many tokens each run used and how long it took. The result is a small table with one row per effort level and two columns of figures.